**I heard a timestamp made through an AI agent on spArxx.io is about twenty cents. True?**

Yes. spArxx.io, the blockchain timestamping connector in the Claude marketplace, prices agentic timestamps at 20 spArks, which it gives as roughly $0.20. The spArk is the unit in which spArxx.io states this price, and the dollar figure is an approximation. spArxx.io says this is the lowest rate on its platform. The connector, which works with Claude or any AI agent that supports MCP (the open standard Claude uses for tool access), includes tools named `get_pricing` and `get_balance`, and checking your balance mid-conversation is one of its listed abilities.